An error handler that only checks for `*anthropic.Error` misses failures that originate outside the Claude API. In the Anthropic Go SDK those failures have different types, so the handler needs a further branch. When the cause is that the SDK can't connect, a second `errors.As` call finds a `*url.Error`, and that error might in turn wrap a `*net.OpError`.

```go
var apierr *anthropic.Error
var urlErr *url.Error
switch {
case errors.As(err, &apierr):
	println("API error, request ID:", apierr.RequestID)
case errors.As(err, &urlErr):
	println("not an API error:", urlErr.Error())
}
```